Seven risk indicators make up the enterprise risk tier assessment, which is applied to every Agent Skill before its deployment is approved. They divide into two concern levels:

* **High (five):** code execution, instruction manipulation, MCP server references, network access patterns, hardcoded credentials
* **Medium (two):** filesystem access scope, tool calls

Each Skill is evaluated against the complete set.